**The Chats and sessions setting on a tag**

**Chats and sessions** is a setting on each tag on the claude.ai tags page (claude.ai/admin-settings/tags). An owner sets it to **Optional** or **Required** so that members can add the tag to a chat or session that isn't in a project. A tag configured this way is a prerequisite for a Usage and Cost Analytics API report with chat and session tags, which is in beta for eligible Claude Enterprise organizations.